Someone who wants to analyze spend, or to handle expenses, bills and approvals, can find a Claude marketplace entry described for that purpose. Adding it is done with the "Add to Claude" button on its page. The entry is Ramp, the work it describes takes place in Ramp, and its address is claude.com/marketplace/plugins/ramp.